One part number, two customers, two sets of supplier requirements is a situation a buyer has to see. A part might need only ISO 9001 and a certificate of conformance for one customer program, while another program demands AS9100 and a level-3 PPAP (production-part approval package). The decision belongs to the buyer, so the differing sets are shown as they are and kept unmerged. "Surface the variation and let the buyer decide" is how the Claude for Manufacturing supplier-quote-request skill phrases this instruction to Claude.